A volunteer who runs a neighborhood gardening club has been asked to lead the spring planning session. She has no budget for software and wants slides that let members respond instead of just listening. She already uses Claude to draft her newsletters and wonders whether it can help here too.

One option is Menti, a plugin by Mentimeter listed in the Claude marketplace at claude.com/marketplace/plugins/menti. Its purpose, as the listing's tagline puts it, is to "Make Mentimeter presentations." Mentimeter's listing says Menti creates interactive presentations for free, which fits her lack of a budget. To use it, she opens the marketplace page and selects the "Add to Claude" button, which opens in a new tab.